An engineer on a hedge fund's internal tools team runs his own agent framework. He found a set of S&P Global finance skills packaged for Claude and worries they will only work inside Anthropic's desktop app.

The README of the S&P Global Plugin, in the `anthropics/financial-services` GitHub repository, says otherwise. The plugin follows the Claude Cowork standard, but according to the README "all skills and the underlying data layer are platform-agnostic." The skills are built on open standards, specifically MCP, and are designed to work across AI platforms and agent frameworks. The README invites reuse directly: "If you want to use these skills in another environment, please do." He can take the skills into his own framework, provided he has access to S&P Global data through a subscription.